Users of a coaching website upload session recordings and sometimes see an error after a wait. The full-stack developer is puzzled: the browser shows `504`, but the server logs later show `200` for the same upload.

The Scribe runbook in the partner-built Zoom plugin for Claude identifies this as a browser/edge timeout race. When Zoom Scribe fast mode (one short file, immediate JSON response) is exposed through a hosted browser UI, the runbook prefers an async wrapper. The browser uploads once, the backend returns `202` with a request ID, and the frontend polls for completion. This avoids losing successful transcriptions to edge/client timeout races. The developer restructures the upload that way, so a frontend `504` followed by a backend `200` is handled by polling with the request ID instead of assuming the transcription failed.